Dreams added Claude Fable 5.2 (`claude-fable-5-2`) to its supported models on November 9, 2026, the same day that Anthropic launched the model. The feature was in research preview on Claude Platform at that time. Claude Fable 5.2, the newly supported model, was built for demanding reasoning and long-horizon agentic work.